A solutions architect at a consulting firm has a working device and network check for a client, and now has to connect it to the call itself and send the results somewhere on the server. The check is built on the Zoom Probe SDK, which does diagnostics and does not join meetings or sessions. The probe-sdk skill in the partner-built Zoom plugin for Claude, in Anthropic's knowledge-work-plugins repository, lists three chains to other skills in the plugin:

- A meeting pre-join gate chains with the meeting-sdk web skill (`../meeting-sdk/web/SKILL.md`).
- A video session readiness gate chains with the video-sdk web skill (`../video-sdk/web/SKILL.md`).
- A telemetry or report ingestion backend chains with the rivet-sdk and rest-api skills together.

The architect picks the first or second chain depending on whether the client runs meetings or video sessions, and adds the third for collecting reports.